**The `\@` escape in the `ant` CLI**

`\@` is how a literal leading at-sign is written for Anthropic's `ant` CLI. Normally, a string that begins with `@` in a stdin body or a structured flag value is read as a file path and replaced by that file's contents. Putting a backslash in front turns off the file load, so the `@` is sent as an ordinary character. In those two places the escaped value is written either unquoted or in single quotes, as in `'\@handle'`.